Can a helper function go into someone else's library and still be reused in your own product? The founder of a one-person software shop asks this before offering her code to the Anthropic SDK for Rust. Under the project's Individual Contributor License Agreement v2.2, the answer is yes: the agreement "does not change your rights to use your own Contributions for any other purpose." She grants a license to Anthropic, PBC and to the recipients of software that Anthropic, PBC distributes. Apart from that license, she reserves all right, title, and interest in and to her Contributions. The function she submits therefore remains hers to use in her shop's product, while Anthropic, PBC and those recipients hold the licensed rights the agreement grants.